By the time Ruby code receives a response while stepping through a tool conversation, the bookkeeping for that turn is finished. The Claude API's beta tool runner has appended both Claude's message and the tool result to its history before handing control back, so anything added next comes after a complete turn. The method that moves the loop forward a single turn in this way is `next_message`.

```ruby
message = runner.next_message   # this turn is already in the history
runner.feed_messages({role: "user", content: "Also check Boston."})
```